**Naming convention for Claude Platform workspaces?**

*About to create our first few. Thinking `ws1`, `ws2`, `ws3` and sorting out the structure later. Bad idea?*

Reverse the order: settle the structure before creating anything. Three needs should shape it, namely billing, access control, and usage tracking. Ask whose costs have to be seen separately, who should be able to get into what, and which usage you want to follow on its own.

Then choose names that state each workspace's purpose. "Dev - Internal Tools" and "Production - Customer Chatbot" are good models, since each tells a teammate both the environment and what runs there. A label like `ws2` gives no hint of either.